Dana has inherited a recipe-sharing mobile app and wants to write standing notes about the project for her coding agent. She has been staring at an empty document for twenty minutes, unsure whether to begin with the build steps or the folder layout.

She does not have to start from a blank page. Claude Code can draft CLAUDE.md, the context file that Claude reads at the start of every session. In the app's repo she runs:

```
/init
```

Claude generates a starting CLAUDE.md from what it finds in the repo. The result is a first draft and still needs editing. Dana should cut it down to what a new joiner would need on day one, keeping the build, test and lint commands, the conventions that matter, and the things Claude keeps getting wrong. The trimmed file then goes into Git at the repo root.